**Q: Picking a prebuilt worker today for a Claude Managed Agents self-hosted sandbox. The agent will call our in-house inventory lookup. CLI or SDK?**

SDK. An inventory lookup that your code runs is a custom tool, and of the prebuilt options only the SDK worker can serve one. The `ant` CLI worker gives you no means of registering a custom tool implementation.

The SDK worker is the `EnvironmentWorker` class, which exists in the Python, TypeScript and Go SDKs. You hand it your tool through its `tools` factory (`ToolsFunc` in Go), next to the built-in toolset. If your design uses the sandbox-per-session pattern, run the SDK worker inside the sandbox. Custom tools in self-hosted sandboxes are currently in beta.